Volunteer-matching software is built by six developers at a nonprofit, and their manager wants a scripted feed of how much they use Claude Code. The nonprofit is on the claude.ai Team plan, and she can't work out how to get an admin credential there.

The feed she has in mind is the Claude Code Analytics API, which returns daily aggregated Claude Code usage metrics. Its endpoints belong to the Admin API, and the Admin API isn't available to organizations on the claude.ai Team plan. The analytics endpoint therefore can't be called through the Team plan organization.

Her next question should be whether the nonprofit also has a Claude Console organization. If it does, the Admin API can be used with that organization, for example with a Console Admin API key. The records returned cover only usage authenticated against that Claude Console organization.